**Getting several sub-agents to run at once**

To have sub-agents, the workers of a main agent, run side by side in the Claude Agent SDK for Python, change the system prompt rather than the code. The orchestrator (the main agent) has to be told to do it, for example to launch one researcher per topic within the same turn and not wait for one to finish before starting another. The SDK runs sub-agents in parallel when a single model turn contains more than one call to the `Task` tool.